**Filling in a technical one-pager**

A bike-share company's lead engineer asks for three answers before approving a maintenance planner made of cooperating agents: how mature the feature is, where it runs, and what remains after a session finishes.

The feature is multiagent orchestration in Claude Managed Agents, where one agent coordinates others within a session. It is in beta, with the header `managed-agents-2026-04-01`. It is offered in beta on the Claude API, Claude Platform on AWS, Claude Models on Google Cloud (Anthropic managed) and Amazon Bedrock. Bedrock accepts only the `coordinator` type in the `multiagent` block, without `multiagent_20261001` or advisor models.

Sessions are stateful resources, and their transcripts persist until you delete them. The feature is not eligible for zero data retention (ZDR), with one exception: self-hosted Managed Agents under Legacy ZDR.